Reviewing a junior colleague's cost of capital tab, a portfolio manager needs to tell which numbers were typed in, which come from another sheet and which are computed. The WACC (weighted average cost of capital) sheet template in the dcf-model skill, from Anthropic's financial-services GitHub repository, labels its rows this way.

Three values are links to the DCF (discounted cash flow) sheet: the tax rate, the current stock price and shares outstanding. Hardcoded inputs are marked `[Yellow input]`: the risk-free rate, beta, equity risk premium, credit rating, pre-tax cost of debt, total debt, and cash and equivalents. Cost of equity and after-tax cost of debt are marked `[Calculated blue]`. The final weighted average cost of capital is marked `[Green output]`. To update the tax rate, then, the manager edits the DCF sheet, while a new beta goes into its yellow cell on the WACC sheet.